Workspace-scoped resources on Claude Platform include three kinds of object: files made with the Files API, Message Batches made with the Batch API, and Skills made with the Skills API. Each belongs to a single workspace, and a request that runs in a different workspace has no access to it. Prompt caches follow a similar rule, being isolated by workspace on the Claude API and on some cloud platforms.